**Q: If the empty effort-changing system message is accepted at any position, can I slot it wherever is convenient in my Claude `messages` array?**

Accepted and advisable differ here. A per-message effort message (beta `mid-conversation-output-config-2026-07-01`) looks like this:

```json
{"role": "system", "content": [], "output_config": {"effort": "<level>"}}
```

On its own it is exempt from the placement rules for mid-conversation system messages, and the Claude API takes it anywhere. You should still add it after everything already sent, then keep it in place on later requests.

The exemption ends when it sits next to a system message that has content. Both messages must then follow the rules: come after a `user` message (or an `assistant` message ending in server-tool use), be last in `messages` or be followed by an `assistant` turn, and never be `messages[0]`.